PIL and OpenCV are examples of the basic image-processing libraries to put in a container for Claude Fable 5.1 vision work. The container should also hold the raw images or videos, and the model should run as an agent with access to it. This arrangement delivers the full benefit of iterative analyzing, cropping, and visual verification on complex visual inputs such as dense charts.